Before implementing a call to the Zoom Calendar API, a developer should look up that operation's page on the Zoom API Hub and read the exact scopes listed there. The reason is that each operation defines its own scope names, and these are frequently granular. This advice appears in the notes of `references/calendar.md`, the Calendar endpoint inventory in the partner-built Zoom plugin for Claude from the anthropics/knowledge-work-plugins repository.